The Discover tab in Claude Code lists the plugins available on the user's marketplaces, which are the shared sources that plugins resolve through. A user can search that list and pick a plugin from it. The plugin panel covers the stage after installation: it shows everything an installed plugin added, and it is where the user manages the plugin or uninstalls it.